**I pasted `unsupported_request_behavior` from our Python service into the TypeScript message thread helper. Does the option have another name there, and can I pass it on `send`?**

TypeScript spells it in camelCase, `unsupportedRequestBehavior`, while Python uses `unsupported_request_behavior`. The value is `"continue_unthreaded"` in both. You choose it when you create the helper:

```typescript
import Anthropic from "@anthropic-ai/sdk";

const client = new Anthropic();

const thread = client.beta.messages.thread({
  model: "claude-opus-5-6",
  max_tokens: 16000,
  unsupportedRequestBehavior: "continue_unthreaded",
});
```

With it set, a `thread_unsupported_request` error from the Claude API makes the helper send that turn and every later one without `thread`. Message threads are in beta. The helper needs `@anthropic-ai/sdk` 1.2.0 or Python `anthropic` 2.2.0, or later. The spelling is per language, so check it again for any other SDK.